**Q: We have two MCP servers behind one Claude Enterprise tunnel. Do we add a single connector for the tunnel? What URL would it use?**

Add one custom connector for each MCP server, so two in your case. Each URL joins three parts: the route name, the tunnel domain shown on the tunnel's page in claude.ai, and the server's path. The route name is what you called the server in the tunnel stack's configs.

For a route named `docs`, the tunnel domain `abc123.tunnel.anthropic.com`, and the path `/mcp`, the URL is:

```
https://docs.abc123.tunnel.anthropic.com/mcp
```

If you are deploying another install of an existing tunnel, skip every server that already has a connector.